**Four ways to cite a fact in a trial forecast**

A registry fact is cited by the trial's NCT id in square brackets, as in `[NCT01234567]`. Three more bracketed forms exist alongside it: a PubMed id written `[PMID 12345678]`, a DOI written `[DOI 10.xxxx/yyyy]`, and an address written `[URL https://...]`. No fact is exempt, and the citation is placed inline. The requirement comes from reference/sources.md in the Clinical Trial Forecast skill, which sits in Anthropic's anthropics/life-sciences repository.